**Self-check quiz: getting ready to test Continue with Claude on claude.ai**

These questions cover sign-up from your connector, the Signing in with Claude beta feature in which a dialog box offers **Continue with Claude** to people adding your connector. Each connector has a test page on claude.ai for trying it.

**1. You have a test OAuth app and another that your live server uses. Which one does the claude.ai test involve?**
The live server's app, for both the test and the review. Set up the feature and check the result on your test server first, then deploy the changes to the authorization server that your listing uses.

**2. A colleague offers an account on your company's Enterprise plan. Should you accept?**
Look for another if you can. On a Team or Enterprise plan, the test might be blocked, or it might add the connector for the entire organization. An account on a Free, Pro, Max, or Ultra plan that can add connectors is the better choice.

**3. The account you picked isn't the one you use in the Claude Console. How do you open the test page with it?**
Find the connector under **Connectors** on the app's **Settings** tab, select **Copy test link** from the row's menu, and open the link as that account. **Test sign-in**, on the same row, opens the page as your Console account.

**4. Your product already has a user with the test account's email address. Does it matter?**
Yes. The test needs to create a new account, so no account with that address may exist in your product. The browser must also be logged out of your product.

**5. What remains after the last check passes?**
Remove the connector from Claude, delete the account that the test created in your product, and log out.